**`principal_ids[]` on List API Keys**

`principal_ids[]` is an optional array-of-strings query parameter of the Claude API's beta List API Keys endpoint, `GET /v1/organizations/api_keys`. It filters by principal, meaning the user or service account that an API key acts as, identified by ID. An empty value has a special meaning: it matches the keys that act as neither a user nor a service account.

```bash
curl -G https://api.anthropic.com/v1/organizations/api_keys \
    -d 'principal_ids[]=user_01WxYzAbCdEfGhJkMnPqRsTu' \
    -H 'anthropic-version: 2026-10-21' \
    -H "Authorization: Bearer $ANTHROPIC_API_KEY"
```